Longer-horizon work, better context management, and tool calling that stays reliable across the chain of tasks an agent runs: these were the three areas where one enterprise customer wanted to push Claude further as of July 8, 2026. The customer was Thomson Reuters, the content and technology company behind Westlaw and Practical Law. According to an Anthropic article published that day, its CTO Joel Hron and his team were eager to test those boundaries using Claude Fable 5, and to keep doing so with later Claude models.